Giving agents access to internal systems without moving those services outside the enterprise boundary is the purpose Anthropic gives for MCP tunnels. In the Claude changelog entry of May 19, 2026, Anthropic wrote that with the feature "agents can reach internal systems while those services stay within your enterprise boundary." At that date MCP tunnels were a research preview for API accounts, connecting Claude to MCP servers on a private network.